`compartment_id` is a read-only String attribute of the `anthropic_workspace` resource in the Anthropic Terraform provider, identifying the Workspace's encryption compartment. When an AWS KMS customer-managed encryption key (CMEK) that isn't bound to a user profile is configured, this value is referenced in the KMS key-policy condition so the key is scoped to the compartment. On GCP and Azure, Anthropic enforces the compartment binding automatically, and the key configuration does not need to reference the value.